# The Microsoft 365 connector for Claude: what it does and who sets it up

The Microsoft 365 connector links Claude to an organization's Microsoft content. Once connected, a person can ask Claude about their Outlook, SharePoint, OneDrive, and Teams content. The connector also has write tools, which let Claude change things instead of only reading them. With those turned on, Claude can send mail or update files on the person's behalf.

Connections are individual. Each person signs in with their own work or school account, and Claude acts as that person. What Claude can reach or change is bounded by what the account can already reach or change in Microsoft 365. An employee who is able to open a project's SharePoint site, for instance, can ask Claude for a summary of the documents stored there.

Setup is divided between two roles, and a single person may hold both.

The first role sits in Claude. On Team and Enterprise plans, an Owner or Primary Owner adds the connector and limits its tools. Enterprise plans also allow this for a member whose custom role has **Libraries** set to **Can manage**. Free, Pro, Max, and Ultra plans skip this part, because they need no setup in Claude.

The second role sits in Microsoft Entra. A Global Administrator approves the connector for the tenant, which is the organization as it exists in Microsoft Entra. This approval is required on every plan, including the four that need nothing done in Claude.

One more condition applies to each individual: anyone who connects must have an active Microsoft 365 account in that tenant.